Kenji's workstation setup script registers a dozen MCP servers with `claude mcp add`, several at once, while other Claude Code sessions are open. Now and then one command gives up because it couldn't get the lock on `~/.claude.json`, and he has wrapped each call in a retry loop.

Claude Code v2.1.318 and later lets him extend the wait. `CLAUDE_CODE_CONFIG_LOCK_WAIT_MS` is the number of milliseconds that a command adding or removing a `user` or `local` scope MCP server keeps trying for that lock before failing.

```bash
export CLAUDE_CODE_CONFIG_LOCK_WAIT_MS="60000"
```

Placed at the top of his script, this gives each command a minute. Without the variable, the wait is about 10 to 20 seconds. The setting only lengthens the wait: a value shorter than that has no effect.